**"All proposals, nothing installed"**

Failure classes, provenance-tagged playbook drafts (each claim annotated with the number of incidents behind it), a seeded `lessons.md`, an alert-coverage report, and whatever routing conflicts or bus-factor findings turned up all reach the team as proposals, with none of them installed. Consent comes before that work: the team first receives a message listing exactly which sources will be read, and any exclusions are honored. Those are the two ends of Mine, Phase 1 of setup in the On-Call Kit, Anthropic's anthropics/oncall-kit repository for on-call work with Claude.